A solo founder wants Claude to submit her podcast to directory websites, and she would prefer not to write the cycle of sending requests, running each browser action and returning results.

The Python and TypeScript SDKs have a browser toolset class, in beta, for the browser use tool. With it, the SDK runs the loop and the checks that she configures. She supplies a driver, the component that operates the browser, either by starting from a partner's driver or by writing one in Python or TypeScript. To see what writing one involves, she can read the minimal example in the `anthropics/claude-quickstarts` repository on GitHub, in the `browser-toolset` directory. It comes in both languages and controls Chromium through the Chrome DevTools Protocol. The example isn't production code, so she should study it and not ship it as is.